**I'm pretty new to this. We have a web app and I'd like an ONLYOFFICE file manager to show up inside it. Does the ONLYOFFICE Developer Tools plugin for Claude have something for that?**

The skill you want is `apps-embed-sdk`. It covers embedding ONLYOFFICE Apps into web apps using the Embed SDK, which is the package `@onlyoffice/docspace-sdk-js`. ONLYOFFICE Apps was formerly called DocSpace, and the older name appears in the package name. A file manager is one of the cases named in the skill's description, alongside an ONLYOFFICE Apps document editor or viewer. The skill is one of those listed for the ONLYOFFICE Developer Tools plugin in the Claude marketplace.